A product owner at an online retailer has a backlog of bug fixes and small features, and she wants them to come back finished and tested, without half-written code left for her developers to complete. Factory, the Claude-powered autonomous software engineering platform on the Claude Marketplace, addresses this in two items of its listing. The first, "Ship end-to-end work," says teams can delegate features and fixes through tested implementation. The second, "Automate the SDLC," concerns the software development lifecycle and says automation reaches from planning and coding to review, incidents and more. By Factory's account, then, she could hand over a fix and have it carried through implementation and testing, and her team could also automate the stages around it, such as review.